**Q: Python-only shop here, no JavaScript runtime anywhere. The claude-api skill's eval scaffold is an `.mjs` file. Do I need to install Node just for this?**

There's no need. Having neither `node` nor `bun` is common in Python-only projects, and the eval runner for your Claude app can be written in your project's language. It has to follow the same contract as `runner-scaffold.mjs`:

- rows in `results.jsonl` for per-case results
- transcripts at `traces/<id>_rep<k>.json`
- an `errors.jsonl` file
- variant directories named `baseline` or `v<N>`

Use the skill's `shared/evals/report/SCHEMA.md` as the field reference for those files. Your version should also keep the scaffold's properties, including resume, backoff and the harness-integrity gate.